**Which file to open for Zoom Contact Center on Android**

A developer who wants a 5-minute preflight and debugging checklist for the Zoom Contact Center SDK for Android opens `RUNBOOK.md`. Common issues are in `troubleshooting/common-issues.md`, SDK lifecycle is in `concepts/sdk-lifecycle.md`, service patterns are in `examples/service-patterns.md`, and the Android reference map is `references/android-reference-map.md`. All five files accompany the `contact-center/android` skill of the partner-built Zoom plugin in Anthropic's anthropics/knowledge-work-plugins repository.